**`stream.get_final_message()`**

`stream.get_final_message()` is a method in the Python SDK for Claude that returns the assembled, complete message object once streaming has finished. It is called inside the `with client.messages.stream(...) as stream:` block, after the loop over `stream.text_stream`. The result suits database storage, conversation history or further processing.

```python
with client.messages.stream(
    model=model,
    max_tokens=1000,
    messages=messages
) as stream:
    for text in stream.text_stream:
        pass  # Send to client in real application

    final_message = stream.get_final_message()
```